Scope names in the Zoom Tasks API are defined per operation, according to the Tasks reference in the partner-built Zoom plugin for Claude (part of Anthropic's knowledge-work-plugins repository). A scope is a named permission that an app needs in order to call an operation, and the reference says these names are frequently granular. It therefore instructs developers: "Check the API Hub operation page for the exact scopes before implementation."